**Building an error switch here. When should I expect `invalid_request_error` from the Claude API?**

Mostly alongside HTTP 400, which the Claude API sends when something is wrong with the format or content of your request. Read the error's `message` value, because it may name the problem you need to fix.

Two cautions apply to your switch. The API might reuse `invalid_request_error` for other 4XX status codes that lack a dedicated error type, so branch on both the status and the type instead of treating them as a fixed pair. A 400 also doesn't always mean a bad request: the API returns one when usage reaches an organization or workspace spend limit that you set.